**If I write "always run the formatter after editing a file" into my Claude Code output style, can I count on it happening every time?**

No. An output style, the session-wide instructions that set Claude's role, tone and response format, only hands Claude instructions to follow. It carries no guarantee that an action always occurs, or that one never does. When a step must happen without exception in Claude Code, use a hook. Formatting after each edit is a typical job for a hook, and so is blocking a command. Keep the output style for shaping how Claude responds and works with you.